Keeping the device awake and connected is the right advice for some tasks in a Claude Desktop SSH remote session, despite the fact that the Claude Code engine can otherwise go on working on the host during a disconnect. The advice applies when the task relies on tool calls that need an answer from Claude Desktop. Without the app on the other end, a call of that kind either sits waiting or fails.